# Troubleshooting pre-configured SSH connections in Claude Desktop

These entries cover connections that an administrator defines with the `sshConfigs` key, either in the Claude Desktop configuration or in Claude Code's managed settings.

**The connection is listed, but Claude Desktop won't connect.** Compare the connection's resolved hostname with `sshHostAllowlist`. A connection that matches no entry still appears in the environment picker, and the app refuses to connect to it. Also confirm that SSH remote sessions are on, since `sshConfigs` doesn't turn them on.

**One connection is missing and the rest are present.** In the Claude Desktop configuration, an entry with a missing or invalid field is ignored while the others are kept. An `sshPort` value written in quotes is one such error.

**Every connection from Claude Code's managed settings is missing, with no message.** Claude Code is stricter about bad entries. A single invalid one makes it drop the whole `sshConfigs` key from that file or policy, and the app shows nothing about it. The remaining keys still apply, `disableDesktopLocalSessions` among them, so local Code sessions can stay off while those connections are gone.

**The configuration that users applied locally no longer takes effect.** Check whether `sshConfigs` was added to Claude Desktop's own profile, registry policy or Linux file. Doing that makes the app stop reading what users applied. On such devices the key belongs in Claude Code's managed settings.

**A connection defined in Claude Code's managed settings shows different details.** The picker combines Claude Code's connections with those in the Claude Desktop configuration. When two share an `id`, it shows the Claude Desktop one, so look for the same `id` there.